**Architecture Notes heading in Anthropic's sample CLAUDE.md**

"Architecture Notes" records design facts and constraints in the sample project-level CLAUDE.md from Anthropic's guide "Scaling agentic coding across your organization". CLAUDE.md is a Markdown file of project context. For the guide's sample cloud task scheduler, the bullets name the queue technology behind job management, set a requirement on external API calls, and give a performance practice for database queries:

```markdown
## Architecture Notes
- Task scheduling uses Redis queues for job management
- All external API calls must include retry logic and timeouts
- Database queries should use connection pooling for performance
```